**Default auto-compact thresholds in Claude Code**

Default auto-compact thresholds are the per-model boundaries for Claude Code's automatic compaction, the pass that replaces a long conversation with a structured summary. No single number applies everywhere, since the defaults differ from one model to another. Configuration matters too: the `/autocompact` command, given a token count as in `/autocompact 500k`, sets how full the context window gets before the pass runs.